**Repeat runs and rare events in Claude measurements**

Running an evaluation again seldom gives an identical number. Three of Anthropic's measurements on the Claude Platform show how different that variation can look.

*Pass rates moved a lot.* Terminal-Bench 3 is a terminal-agent benchmark with 74 tasks. On August 27 to 28, 2026, Anthropic ran each model through it twice at `high` effort on Claude Managed Agents, with a custom shell and a custom file editor replacing the built-in tools. Single runs swung by 5 to 11 points, and the reported score is the raw pass rate over all 148 attempts. Version and harness also limit comparison: these version 3.0 scores can't be set beside the public leaderboard, or beside the Terminal-Bench 4.0 results in the Claude Opus 5.5 system card, produced in Claude Code at `max` effort.

*Session costs moved little.* Anthropic priced prompt cache settings on Claude Fable 5.1 on August 23 and again on August 26, 2026. One setting used keep-alive requests, which resend an unchanged prefix so that the 5-minute cache stays warm. The first date sent them with `max_tokens: 1` and the second with `max_tokens: 0`. Per-session costs on the 20-issue schedules agreed within 6%. On the second date, every answered keep-alive request refreshed the cache and reported no output tokens.

*A rare failure shifted a mean.* On Claude Fable 5.2, only 3 of 886 keep-alive requests timed out, all during 45-minute-pause sessions. Each timeout let the cache expire and forced a rewrite of the prefix. The keep-alive mean was $0.65 USD per 5-issue session without the two affected sessions and $0.73 USD with them, $0.20 USD over the 1-hour cache.